Booking a class through a gym chain's assistant takes several lookups: membership, timetable and free spots. The developer sends only the model, the messages and the tools to Claude Sonnet 4.6, and replies arrive later than expected.

The missing field is `effort`, the Messages API parameter that sets how many tokens Claude spends on a response. When it is omitted, Claude Sonnet 4.6 runs at its default, `high`. Setting it explicitly avoids unexpected latency.

For this model, `medium` is the recommended level. It gives the best balance of speed, cost and performance for most applications, including tool-heavy workflows like this one and code generation. Add this to the request body:

```json
"output_config": {"effort": "medium"}
```

Keep `high` for complex reasoning where quality matters more than speed or cost.